`AWS_ROLE_TO_ASSUME` and `AWS_REGION` are the two GitLab CI/CD variables required to run Claude Code GitLab CI/CD (beta) on Amazon Bedrock. `AWS_ROLE_TO_ASSUME` holds the ARN of the IAM role used for Amazon Bedrock access, which is the role the job assumes. `AWS_REGION` holds the Amazon Bedrock region, for example `us-west-2`.